**I've always rewritten history freely between calls: new system prompt, different tools, tidied-up old messages. Any risk now that Claude returns thinking blocks?**

There is a risk. In a Claude API conversation, three kinds of edit can make later thinking blocks invalid: changing the system prompt, changing the tools, or changing earlier messages. Thinking blocks are the response blocks that hold Claude's reasoning, and you send them back so Claude keeps that reasoning on following turns.

These changes can invalidate blocks, which doesn't mean every edit will. Some are safe, and the rules for preserved thinking define which ones. Check an edit against those rules before you apply it to a conversation that contains thinking blocks.